`DELETE /v1/compliance/apps/projects/{project_id}` in the Claude Compliance API words its 404 `not_found_error` differently from the endpoints that read a project. When the project is missing, the delete call returns:

```text
No project found with provided id, or it has already been deleted.
```

The project detail, attachments, and collaborators endpoints answer the same situation with a shorter message:

```text
No project is found with the provided id.
```

Error handling should match on the status code and `error.type`, because message text might be reworded over time.